**Copying a proxy line from Bun into Deno**

Two volunteers build tools for a community theater. One generates program notes with Claude in a Bun script; the other writes ticket-desk replies in Deno. Both must send requests through the same intermediary server, and the Deno author wonders whether his colleague's one-line setting can be pasted over.

The two runtimes need different code in the Anthropic TypeScript SDK, though both use `fetchOptions`. Bun accepts the proxy's URL directly under `proxy`:

```typescript
const client = new Anthropic({
  fetchOptions: {
    proxy: "http://localhost:8888"
  }
});
```

Deno takes an extra step. The URL goes to `Deno.createHttpClient`, and the resulting HTTP client is supplied under `client`. The SDK itself is imported through an `npm:` specifier:

```typescript
import Anthropic from "npm:@anthropic-ai/sdk";

const httpClient = Deno.createHttpClient({ proxy: { url: "http://localhost:8888" } });
const client = new Anthropic({
  fetchOptions: {
    client: httpClient
  }
});
```